Coinversa Pulse, a Claude marketplace plugin for Hyperliquid data, covers HIP-4 prediction and outcome markets. Its tools with the `hip4_` prefix include `hip4_cross_product_overlap`, `hip4_daily_volume`, `hip4_most_active`, `hip4_outcome`, `hip4_outcome_recent_trades`, `hip4_outcome_summary`, `hip4_outcomes`, `hip4_perp_position_context`, `hip4_questions`, `hip4_recent_settlements`, `hip4_top_traders` and `hip4_trader_outcomes`. Like the rest of the plugin's more than 100 tools, they are read-only according to the listing.